Participants in Anthropic's Claude Code, Level 2 workshop each bring one engineering project that they would like to hand off. Where their company allows it, they work in their own repo. If the company does not allow it, they use Anthropic's practice repo, which means the workshop can be completed with no company code.